`SessionCreateParams::builder()` in the Rust SDK assembles the request for a new Claude Managed Agents (beta) session. On the builder, `.agent(...)` takes the ID of an existing agent and `.environment_id(...)` takes the ID of an existing environment. Calling `.build()` produces the params, and further settings such as `.async_tools(...)` and `.budget(...)` follow that call.

```rust
let cap = BetaMonetaryAmount::builder().amount("2500").currency(BetaCurrency::Usd).build(); // cents
let params = SessionCreateParams::builder()
    .agent(&agent_id)
    .environment_id(&environment_id)
    .build()
    .async_tools(BetaManagedAgentsSessionAsyncToolsParams::enabled())
    .budget(BetaManagedAgentsBudget::limit(cap));
```